**Q: New here. People keep mentioning "skills" for Claude. What are they, and do I have to build them all myself?**

Agent Skills on Claude Platform are reusable packages made of instructions, metadata and, optionally, scripts. Claude uses a skill automatically when it is relevant to the task at hand.

You don't have to write every one, because there are two kinds. Pre-built Agent Skills come from Anthropic and cover PowerPoint, Excel, Word and PDF files. Custom Skills are the ones you author yourself and upload to your workspace. If your goal is working with spreadsheets or slide decks, look at the pre-built set first. For a procedure specific to your team, package it as a Custom Skill.